A prefix check is applied by the API to each Claude Fable 5.2 request. Two things together make it fail: `system`, `tools` or earlier messages have been changed mid-conversation, and thinking blocks are then sent back. A failed check means the request gets a 400 error. Code moving from Claude Opus 5.5 to `claude-fable-5-2` can be tested for such requests before the switch.